**Creating, renaming and configuring a Claude Tag Bundle from C#**

A developer who wants to create or rename a Claude Tag Bundle from C#, or to work with its credentials and domains, needs the support that arrived on 2026-12-22 in Anthropic C# SDK 13.25.0. Read-only repositories on a bundle date from eight days earlier, 2026-12-14, and the SDK version that introduced them was 13.21.0.